To make `Anthropic\Client` and its `$client->beta` Managed Agents methods available in a PHP codebase, the project needs the SDK added through Composer, together with Guzzle. The setup for Claude Managed Agents requests both packages in the same step, before any environment, agent or session code is written. From the project directory, the command that does this is:

```bash
composer require "anthropic-ai/sdk" "guzzlehttp/guzzle"
```